A high school history teacher has a careful method for turning a reading into a worksheet, and he would like Claude to follow that method every time. He has never programmed and assumes that customizing Claude this way is work for engineers.

Creating a skill is within his reach. Skills are folders of instructions, scripts, and resources that Claude loads dynamically for specialized tasks, and anyone can create one by writing instructions in Markdown, a plain-text formatting syntax. Simple skills need no coding, so the teacher can describe his worksheet steps in ordinary sentences and lists.

If a colleague in the computer science department later wants more advanced functionality, she can attach executable scripts to a custom skill. Scripts are an option, not a requirement for a simple skill. Using skills in Claude does require code execution to be enabled.